A cloned repository cannot undo your decision to confine Claude's file reads to the working directories in Claude Code, though it may enable that restriction for itself. One `true` in any settings file is enough, and `false` counts as no value at all. The Boolean with this behavior is `permissions.blockReadsOutsideWorkingDirectories`, which requires v2.1.257 or later:

```json
{"permissions": {"blockReadsOutsideWorkingDirectories": true}}
```

When no file sets it, the default, the permission mode governs outside reads.